Screening names by sector or by metric, looking at the earnings calendar, and pulling a tearsheet (a brief summary sheet) are three tasks that a Claude user can carry out through one marketplace entry. The tearsheets can cover a company, an ETF, a country or a market. Bigdata.com is the Claude marketplace listing that offers these functions.